**Does `working` on a Claude Code background session mean Claude is actively doing something this second?**

Not necessarily. In `claude agents --json` output, a `state` of `working` covers two situations: a turn is running, or the session is between steps of work it drives on its own, such as a `/loop` iteration or a wait on CI. To learn whether the process is active at this moment, check the separate `status` field for `busy`.

Two end states are simpler. `failed` means an error ended the task, and `stopped` means the session was stopped. These background sessions are the ones shown in agent view, a research-preview feature.